Batch size, in content moderation with the Claude API, is the number of user messages included together in one prompt for Claude to assess. It involves a trade-off between cost and quality. Larger batches can lower costs, but they might also lead to a slight decrease in moderation quality. Finding the optimal size for an application's specific needs might require some experimentation.